**Why does the k12-lesson-differentiation skill care about row heights in tables? Wouldn't the layout just size itself?**

It would size itself badly. The skill, published in anthropics/k12-teacher-skills, warns Claude that a row left to size itself around empty cells "collapses to almost nothing," which would leave a student no room to write on the printed worksheet. Claude is therefore told to set a height on every row that someone writes in. The skill's guidance is about an inch and a half for a student's cell, rising to as much as two inches for the youngest students.